A mobile developer, Yusuf, opens Claude Code in VS Code at a moment when his company's rules haven't come through. He has never picked a mode for his sessions, and he remembers that this situation used to put him in Manual mode. This time the session starts somewhere else, and he asks a teammate whether something is broken.

Nothing is. Claude Code 2.1.326 changed the starting mode for this case: terminal and VS Code sessions with no mode set now start in auto mode, not Manual mode, when the organization's policy hasn't loaded. Both conditions have to hold. No mode has been set for the session, and the organization's policy has not loaded. Yusuf met both, which is why he saw auto mode. A colleague running Claude Code in a terminal under the same two conditions would start in auto mode as well.